**Q: What is `sora2-i2v` in QuickDesign?**

It is the slug for Sora 2 Image-to-Video in the QuickDesign skill, part of the anthropics/claude-plugins-community repository on GitHub. QuickDesign is a command-line tool for generating AI images and videos. The skill lists the model under category `video_generate`, provider `kie` and status opt-in.

The skill describes Sora 2 as a cinematic single-shot model whose native audio mix is cleaner than that of Seedance, another video model in QuickDesign. It also names two gaps. Sora 2 has no reference grammar, meaning no labels such as `@Image1` for pointing at a reference image inside the prompt, and it has no audio-continuity primitive for carrying the same voice from one clip to the next.